**I figured a `tool_addition` block pointing at an unknown tool name would be silently skipped. Is that safe to rely on?**

It isn't skipped; the request fails. In mid-conversation tool changes (a Messages API beta enabled by a beta header, on models such as `claude-opus-5`), a `tool_addition` or `tool_removal` block points at a declared tool through its `tool` field:

```json
{"type": "tool_addition", "tool": {"type": "tool_reference", "name": "search_orders"}}
```

The `name` must match a tool declared in the request's `tools` array. If `search_orders` is absent from `tools`, you get a 400 error. On the Claude API, that error has `error.details.error_code` set to `tool_reference_unresolved`, which your error handling can check. Fix it by correcting the name or by declaring the tool in `tools` from the start.